A systems administrator at a retailer on the Claude Team plan copies Claude Code usage numbers from a dashboard into the company's own reporting tool each week. She would prefer to pull the numbers with a script.

The Enterprise Analytics API is the feature for programmatic access, and among Claude subscription plans it is available only on Enterprise. Her Team plan includes the analytics dashboard and contribution metrics, but not this API. Pro, Max, and Ultra lack it too.

SCIM and the Compliance API follow the same pattern: both are available only on Enterprise, not on Pro, Max, Ultra, or Team. SSO is different, since Team and Enterprise both have it. If the retailer wants the Enterprise Analytics API, SCIM, or the Compliance API through a claude.ai subscription, it has to move from Team to Enterprise.